Tobias maintains a booking website for a small chain of climbing gyms. Last week an AI assistant handed him code that called a function the library never had, and another snippet followed a pattern from an old release. He now keeps documentation open in several browser tabs to check each suggestion.

Context7, listed in the Claude marketplace, is aimed at this problem. It fetches up-to-date code examples and documentation directly into the context of an LLM (large language model), meaning the material that the model has in front of it while it answers.

The listing states the benefits in its own words: "No tab-switching, no hallucinated APIs that don't exist, no outdated code generation." A hallucinated API is one that a model makes up. These three outcomes are the listing's claims. Tobias can try Context7 by selecting "Add to Claude" at claude.com/marketplace/plugins/context7-connector.